The trivia-night generator that Samir built in Python shows players a messy dump instead of a clean question. His code prints `message.content` directly, on the assumption that it holds one string.

In the Anthropic Python SDK, `message.content` on the reply from `client.messages.create` is a list of content blocks. A content block is one piece of the reply, and it carries a `type`. The words Samir wants sit in blocks of type `"text"`, so he walks the list, tests each type, and prints `block.text`:

```python
import anthropic

client = anthropic.Anthropic()

message = client.messages.create(
    model="claude-opus-5-6",
    max_tokens=1000,
    messages=[{"role": "user", "content": "Write one geography trivia question."}],
)

for block in message.content:
    if block.type == "text":
        print(block.text)
```

The `if block.type == "text":` check means `block.text` is read only on text blocks of the Claude reply.